After an app update, Gareth notices a change. His slow-starting MCP server, which gives Claude tools for his team's ticket tracker, used to hold up the first message of each SSH remote session in Claude Desktop. Now the message goes out sooner, and Claude doesn't use those tools in its first reply.

In Claude Desktop 20.10192.0 or later, the first message of a new session can go out without a server that takes more than about five seconds to start. Claude can use that server's tools in a later message, once the server has connected. Gareth therefore asks about tickets in a follow-up message.

The longer wait still applies in two cases. Where tool search is off, and in versions before 20.10192.0, the first message waits up to about 30 seconds for such a server.